# Timeline of a local recording with the Zoom Meeting SDK on Windows

Local recording in the Zoom Meeting SDK saves a meeting's video and audio to disk as MP4 files through `IMeetingRecordingController`. The Windows local-recording guide in the partner-built Zoom plugin, part of Anthropic's knowledge-work-plugins repository, attaches several calls to particular moments in the meeting's life.

**Before the meeting starts.** Call `EnableLocalRecordingConvertProgressBarDialog(false)`. The `onRecording2MP4Done()` callback, which fires when MP4 conversion completes, requires this call to have been made before the meeting begins.

**After joining.** Wait for the meeting status `MEETING_STATUS_INMEETING`. The app must be in the meeting before it checks whether it has permission to record, and the guide lists this timing as a common pitfall.

**Just before recording.** Choose the view. To capture gallery view in place of the active speaker, get the `IMeetingUIController` from the meeting service and call `SwitchToVideoWall()` before the recording starts:

```cpp
IMeetingUIController* uiController = g_meetingService->GetUIController();
if (uiController) {
    SDKError err = uiController->SwitchToVideoWall();
}
```

The same controller offers `SwitchToActiveSpeaker()` for active speaker view.

**After `StopRecording()`.** Zoom hands the recording to an encoder process, `zTscoder.exe`, which converts it to MP4, and the app must wait for that process to finish. The guide's integration example checks once per second, using `Sleep(1000)`, until the process is no longer running, and then processes the recording file.

**At shutdown.** Cleanup comes last. The example calls `DestroyMeetingService`, `DestroyAuthService` and `CleanUPSDK()` only once the encoder wait is over.